A data engineer at a travel agency is designing the table that will hold information about Zoom Phone calls. Records about the same call will have to be matched later, and she wants to know which values to keep.

The `build-zoom-phone-integration` skill, from the partner-built Zoom plugin in Anthropic's knowledge-work-plugins repository, says a Zoom Phone integration should persist call identifiers and correlate records. It names three identifiers:

```
call_id
call_history_uuid
call_element_id
```

This is step five of the skill's seven-step lifecycle pattern. Step six affects her design as well: apply migration-safe data mapping (v1 -> v2 -> v3) and handle renamed fields. Her loading code should therefore store these identifiers and allow for fields whose names have changed. The skill lists `references/deprecations-and-migrations.md` among its quick links.